An engineer on a podcast-hosting product has registration through Claude working on a test server and now wants a teammate with a fresh Claude account to try it against the real system.

Sign-up from your connector, a beta feature that offers **Continue with Claude** to people adding a connector, has a test page on claude.ai for this. The engineer first deploys the changes to the authorization server that the listing uses. In the Claude Console, he opens the OAuth app that the live server uses (the test app is the wrong one), goes to its **Settings** tab, and finds the connector under **Connectors**.

How he opens the page depends on who is testing. For his own Console account, he clicks **Test sign-in** on the connector's row. For the teammate, he selects **Copy test link** from the row's menu, and the teammate opens that link while using the fresh account.